**Oops. A team worked in an untagged project for ten days. If I add `cost_code` today, do those days get picked up?**

No. Reports by project tag in the Usage and Cost Analytics API count usage toward whatever value the claude.ai project had at the moment the usage happened. During those ten days the project had no `cost_code` value, so that usage stays under `null` for the tag. Setting, changing, or removing a tag never moves earlier usage. For chargeback, tag each project first and let people start work in it afterward; you can set tags in claude.ai or through the Admin API. These reports are in beta for Claude Enterprise organizations with access to project tags.